Shapes MCP, the connector behind the Shapes plugin in the Claude Marketplace, lets users put HR questions to Claude. The Shapes listing names four example topics: headcount, attrition risk, compensation gaps (written "comp gaps") and time off, followed by "and more". According to the listing, users get instant answers to these questions and do not have to switch tools to get them.